A deployment bot written in Python lets Claude propose a configuration line through a tool, then compares it with an approved list. The bot extracts the line from the raw argument text with a regular expression tuned on Claude Sonnet 4. On Claude Sonnet 5.6, correct lines keep failing the comparison.

Two differences can cause this. Claude Sonnet 5.6 can escape tool call arguments differently from Claude Sonnet 4.5, Sonnet 4 and Haiku 4.5, which can trip up a regular expression. Read the arguments with a standard JSON parser, such as Python's `json.loads`, instead.

The second difference applies when migrating from Claude Sonnet 4: string values on Claude Sonnet 5.6 keep their trailing newlines. A properly parsed line may end in a newline that the approved entry lacks, so check any code that needs an exact match.